**Claude for Microsoft 365 and Claude Science transcripts: local or remote endpoints?** *Microsoft 365 and Google Docs feel like cloud products, so I guessed remote.*

Use the local session endpoints of the Claude Compliance API. They return transcripts of sessions on users' machines for these products:

- Claude Code
- Claude Science
- Claude for Microsoft 365
- Claude in Chrome
- The Claude add-ins for Google Docs, Google Sheets, and Google Slides

Cowork sessions on users' machines are served there too. One condition applies throughout: local sessions are captured while users are signed in with their Claude Enterprise account. The remote session endpoints cover a different group, namely Cowork sessions started on claude.ai web or mobile, Claude Tag sessions started in Slack, and sessions in the new projects experience.